**Docker Compose and Helm: two ways to run self-hosted Claude Managed Agents**

Docker Compose runs self-hosted Claude Managed Agents on a single machine, and that setup is intended for development. It lets a developer start the server, chat with an agent from a terminal and confirm that the agent's tool calls ran in a sandbox container. It is not a production deployment: it serves plain HTTP, and agent tools run on the same Docker host. Anthropic's recommendation for production is Kubernetes, using the two Helm charts that come with the release.